While designing the harness (the code that runs the model's loop) for a comic publisher's lettering assistant, an engineer sketches a status block to send Claude Fable 5 on every step: pages finished, current chapter, and tokens remaining in the context budget.

The third item should come out of what the model sees. In very long sessions, Claude Fable 5 can occasionally suggest a new session, offer to summarize and hand off, or trim its own work. A remaining-token countdown shown to the model is what most often triggers this. For a graphic novel lettered in one long run, that could mean an offer to hand off before the final chapters.

The guidance is to avoid surfacing explicit context-budget counts where possible. If a harness has to show them, a prompt reassurance that ample context remains and the work should continue helps.